A Bundle that was attached to a Slack channel or workspace through Terraform comes off again when the resource that attached it is destroyed. Detachment is the result of that destroy, so check whether you meant to keep the link; a `removed` block, or `terraform state rm` ahead of deleting the block, would preserve it. In the provider for Claude Tag (beta API, limited to Claude Enterprise organizations), the link is called a Bundle target, and its resource type is `anthropic_beta_claude_tag_bundle_target`.